Adspirer Marketing Analytics & Attribution, a read-only plugin in the Claude marketplace, draws on both advertising platforms and Google measurement products. Its advertising sources are Google Ads, Microsoft Advertising (Bing Ads), Meta Ads (Facebook and Instagram), TikTok Ads, LinkedIn Ads, Amazon Ads, ChatGPT Ads and Walmart Connect. Alongside these it reads Google Analytics (GA4), Google Search Console and Google Tag Manager.